**Isn't a second consult over a disagreement wasteful?**

*The advisor has already seen my agent's findings. If it recommends something else, shouldn't the agent simply comply?*

Anthropic's coding prompt for Claude Haiku 4.5 executors says no silent switching. The advisor tool (beta) forwards the conversation to a stronger advisor model, so the advisor did see the retrieved data, but it may have underweighted it. When data and advice diverge, the executor should surface the conflict in one more advisor call, framed like this:

```text
I found X, you suggest Y, which constraint breaks the tie?
```

On cost, the prompt's reasoning is that a reconcile call is cheaper than committing to the wrong branch. This prompt is meant for predominantly coding or write-task workloads.